**The "Pull request" choice in the Code Review cost CSV**

"Pull request" is a choice for the cost CSV in Code Review admin settings. Claude Code 2.1.353 added it on December 18, 2026. Selecting it produces one row for each pull request that was reviewed in the dates you choose, and every row carries that pull request's review count and its cost.